**My shell prompt shows the current branch whenever I `cd` into a repo. A colleague says that's a problem for the workspace archives we saved during a restore of self-hosted Claude Managed Agents. Really?**

Your colleague is right. An agent wrote everything in a session's `/workspace`, so those files are untrusted. You must not run `git` in the unpacked copy, and that rule covers indirect calls: a shell prompt or an editor that invokes `git` for you counts the same as typing it.

Before extracting anything, list each archive and confirm that it holds the files you expect:

```bash
tar -tf "workspace-$session.tar"
```

When you do unpack, use an empty directory, and keep git-aware prompts and editors away from it.